The `thinking` field of a Claude API request configures thinking, which lets Claude reason through a problem before giving its answer. How much of that reasoning is visible is the developer's choice; an application can, for instance, stream a summary of the thinking as it arrives and then show the answer. Reasoning is returned in `thinking` blocks. Adaptive thinking happens when the request calls for it, so a response may contain no such block, while extended thinking is deprecated. What each value of the field does depends on the model.